**Amazon Bedrock and Claude Models on Google Cloud (Google managed)**

Amazon Bedrock and Claude Models on Google Cloud (Google managed) are platforms where the cloud provider acts as data processor for Claude usage. Anthropic does not hold that role on either one. Customers looking for controls equivalent to Anthropic's data retention arrangements should consult the data retention and compliance documentation that each of these platforms publishes for itself.